**Q: I assumed anything we make in Claude Whiteboards stays stuck on that board. Is that true? My team mostly works in Miro.**

No, the work can leave the board. Claude Whiteboards, Anthropic's beta shared board for brainstorming with a team and Claude, offers two routes when you're done. Claude can turn the board into a doc or a deck. Alternatively, you can take the board into Lucid, Miro, or Vani by Zoho and carry on working there. Miro is one of the three tools named in Anthropic's November 10, 2026 changelog, so your team can continue in the tool it already uses.